**Q: A colleague says a language model is useless for showing how a gear train or a hinge works, since it only outputs text. Is that true of Claude Opus 5.6?**

No. Claude Opus 5.6 can produce 3D scenes, simulations, and animated explainers, and it does so by writing code. For your example, you could ask it to write the code for an animated explainer of the gear train or for a simulation of the hinge.

The model can also reason about how physical parts fit together and how they work together, which is the understanding that such an explainer depends on. Both abilities are new capabilities of Claude Opus 5.6.